**Claude Desktop keeps telling me "Try again in a few minutes" when I connect over SSH, and a colleague got `[ETIMEDOUT]`. What should each of us check?**

Your message belongs to the code `[DOWNLOAD_BUSY]`, a download error in SSH remote sessions. Since it keeps coming back, check whether a proxy limits downloads from `downloads.claude.ai`.

If your colleague's message is `Couldn't prepare the deploy locally` with a network code such as `[ETIMEDOUT]`, they should check the connection of their device, the computer that runs Claude Desktop. The same check applies to `[DOWNLOAD_FAILED]`, which is shown with `Check your internet connection or ask your IT team to allow <address>`.